Uninstalling a plugin from an error entry prompts for confirmation as of Claude Code 2.1.326. Browsing plugins also got easier in that release: Home, End, PgUp, PgDn and clicks work on the tab of installed plugins, which shows a count of hidden rows, and they work in the Discover and marketplace lists, which add mouse wheel support and fit short windows. All of these screens belong to the `/plugin` command.